A head of analytics at a retailer is considering having a company-specific data guide generated, and she wants to see a finished one before she commits her team's time. Anthropic's GitHub repository anthropics/knowledge-work-plugins has such a sample. Inside its `data` plugin, the `data-context-extractor` skill includes the file `references/example-output.md`, found at this path:

```
data/skills/data-context-extractor/references/example-output.md
```

The file shows what a generated skill looks like after the bootstrap process. Its subject is "ShopCo", a fictional e-commerce company that uses Snowflake. Because ShopCo is invented, its tables and metrics, such as `SHOPCO_DW.CORE.FCT_ORDERS`, are illustrations. She can read the example `SKILL.md` and the example `references/orders.md` there to judge the shape of the result.